**Worked example: reading a Workspace member record from the Claude API**

Priya maintains an internal tool for her team. A colleague asks which role a particular user holds in a particular Workspace, and sends her two IDs: `user_01WxYzAbCdEfGhJkMnPqRsTu` and `wrkspc_01AbCdEfGhJkLmNpQrStUvWx`. These are the values from Anthropic's example response, where the ID beginning with `user_` belongs to the user and the ID beginning with `wrkspc_` belongs to the Workspace.

The question concerns a single member, so Priya picks Get Workspace Member from the beta organization part of the Claude API. Its route is `GET /v1/organizations/workspaces/{workspace_id}/members/{user_id}`, and filling in the two IDs gives:

```
GET /v1/organizations/workspaces/wrkspc_01AbCdEfGhJkLmNpQrStUvWx/members/user_01WxYzAbCdEfGhJkMnPqRsTu
```

The return type of Get Workspace Member is an object called `BetaWorkspaceMember`. The example 200 response for these IDs is:

```json
{
  "type": "workspace_member",
  "user_id": "user_01WxYzAbCdEfGhJkMnPqRsTu",
  "workspace_id": "wrkspc_01AbCdEfGhJkLmNpQrStUvWx",
  "workspace_role": "workspace_admin"
}
```

Priya goes through the four fields in order. The `type` value, `"workspace_member"`, labels the object as a Workspace member. She compares `user_id` and `workspace_id` with the IDs her colleague sent and finds that both match. The last field, `workspace_role`, settles the question, because it reports the role that this user has in this Workspace. Its value here is `"workspace_admin"`, and that is what she sends back to her colleague.

If the colleague later asks about the same user in another Workspace, Priya repeats the call with that Workspace's ID in the path and reads `workspace_role` again.